Each dream run in Claude Managed Agents reads two things together: an existing memory store and the transcripts of past sessions. From them it builds a new memory store with the content reorganized. Three kinds of change go into that result. Duplicate entries are merged, entries that are stale or contradicted are replaced with the latest value, and new insights are brought to the surface. Dreams are offered on the Claude API as a research preview.